**Authorization header for Create Workspace on Google Cloud (Anthropic managed)**

The `Authorization` header of a Create Workspace request on Google Cloud (Anthropic managed) carries a Google Cloud access token as its bearer credential. Create Workspace is the Claude API operation that adds a Workspace to an organization. In curl, the header is written like this:

```bash
-H "Authorization: Bearer $(gcloud auth application-default print-access-token)"
```

The shell runs the `gcloud` command and places the printed token after `Bearer`. A direct call to `api.anthropic.com` puts `$ANTHROPIC_API_KEY` in that position instead.